Tomás builds a support tool and wants one button to run a specific procedure from his plugin every time. So far he has been sending prompts like "please use the greeting routine" and hoping Claude picks the right one.

The Claude Agent SDK offers a direct route. A skill is a capability packaged in a plugin, and a plugin skill can be invoked explicitly by sending `/plugin-name:skill-name` as the prompt. For a skill called `greet` in a plugin called `my-plugin`, the whole prompt is:

```text
/my-plugin:greet
```

The plugin name prefix belongs in the command, because plugin skills are namespaced with it. Direct invocation is one of two paths: Claude can also use skills from a plugin's `skills/` directory autonomously when they are relevant to a request. Tomás wires his button to the slash form and leaves ordinary chat messages to Claude's own judgment.